Replacing a GitHub Personal Access Token does not force a Claude Managed Agents (beta) session to be recreated. Although the mounted repos are fixed for the session's lifetime, the token for a `github_repository` resource can be rotated in place. First obtain the resource `id`, either from the session creation response or from `resources.list()`. Then pass it with the replacement token to the `sessions.resources.update` method, shown here in TypeScript:

```ts
await client.beta.sessions.resources.update(resourceId, {
  session_id: session.id,
  authorization_token: newToken,
});
```